A support team lead named Rafael drafts first replies when customers ask what data a company holds about them. He is not a lawyer, and he wants to know whether the tool will let him move ahead on his own.

During setup, the `cold-start-interview` skill of the privacy-legal plugin, in Anthropic's claude-for-legal GitHub repository, has Claude explain to non-lawyer users that the plugin will pause before steps with legal consequences. It names four: sending a DSAR (data subject access request) response, signing a DPA (data processing agreement), submitting a DPIA (data protection impact assessment) to a regulator, and giving breach notification.

At such a step, the notice says, the plugin will ask whether the user has reviewed the matter with an attorney and will put together a short brief so that the conversation with the attorney is fast. Sending Rafael's reply is one of those steps.